A `409` on a Confluence page update is what comes back when the version was not incremented. The fix is to read the page and send its version number plus 1 in `version.number`; for a page read at version 7, the update sends 8. That number travels with `id`, `status`, `title`, `spaceId`, `parentId`, `body` and a version `message`. Anthropic's confluence-api skill in claude-tag-plugins states this rule for the v2 update call:

```
PUT /api/v2/pages/{id}
{"id","status","title","spaceId","parentId","body":{...},"version":{"number":<version you read + 1>,"message"}}
```